When a clause goes up to senior counsel, outside counsel or a business decision-maker, the write-up should say why it is dangerous, how the market normally handles the term, what alternative wording meets that market standard, what business impact and exposure are at stake, and which escalation path is recommended. Claude is instructed to cover each of these points for clauses flagged RED (Escalate) by `/review-contract`, a skill in the Legal plugin of Anthropic's knowledge-work-plugins repository. The skill assists with legal workflows and does not provide legal advice.